To launch a Claude Code tab in VS Code straight from a shell, pick the command that matches your operating system and shell. In Windows PowerShell, run `Start-Process "vscode://anthropic.claude-code/open"`. In Windows CMD, run `start "" "vscode://anthropic.claude-code/open"`. On Linux the command is `xdg-open "vscode://anthropic.claude-code/open"`, and on macOS it is `open "vscode://anthropic.claude-code/open"`. All four pass the same address, the Claude Code VS Code extension's `open` URL, which starts VS Code first if it isn't running.